**Worked Exercise: Accounting for the Tools of Paytm Payment Gateway**

**Problem.** Paytm Payment Gateway, a listing on the Claude marketplace, provides 12 tools whose names all start with `fetch_`. Group the tools by subject, count each group and confirm the total.

**Step 1: orders.** Three tools belong here. They are `fetch_all_orders`, `fetch_order_status` and `fetch_order_by_transaction_id`. The running count is 3.

**Step 2: payment links.** This group has two members, `fetch_payment_links` and `fetch_transactions_by_link_id`, which brings the count to 5.

**Step 3: refunds.** Adding `fetch_refund_status` and `fetch_refunds` raises the count to 7.

**Step 4: settlements.** The two settlement tools are `fetch_settlement_orders` and `fetch_settlements_by_date`, so 9 tools are now placed.

**Step 5: the remainder.** Subtracting 9 from 12 leaves 3 tools outside the four groups: `fetch_payment_options`, `fetch_card_bin_details` and `fetch_subscription_status`.

**Check.** The sum 3 + 2 + 2 + 2 + 3 equals 12, which matches the number of tools that Paytm Payment Gateway provides.

**A second way to sort.** The names also share endings across groups. Three end in `_status`: `fetch_order_status`, `fetch_refund_status` and `fetch_subscription_status`. Three contain `_by_`: `fetch_order_by_transaction_id`, `fetch_transactions_by_link_id` and `fetch_settlements_by_date`.